Between site visits, a trial physician skims a forecast on her phone and needs headings and lists that display properly. The clinical-trial-forecast skill, in Anthropic's anthropics/life-sciences repository, fixes this formatting in its report style guide. Report parts are level-2 headings, and each trial or stage subsection is level 3. Labels inside a block are bold run-in text, not headings. A bullet list has its label on its own line, a blank line before the list, and one full sentence per bullet. Each item sits on its own line because lists render only that way, never as an inline " - a - b" run. The guide notes that the reader is sometimes on a phone and wants a short, skimmable report. Its goal is that a specialist can read a section in ten minutes and trust every number.